# Case study: a staging tunnel configured with production values

A team on Claude Enterprise runs two MCP tunnels, one for staging and one for production. An engineer builds the staging install by copying settings from production, and three errors follow.

**First error: `invalid credential` in the tunnel client's log.** The copied connect token, the credential that the tunnel client connects with, belongs to the production tunnel. The engineer replaces it with a staging token. The old token is listed on the production tunnel's page, and production still uses it, so it stays. It would be revoked only if no install there used it.

The engineer also rules out the other causes of this message:

- A tunnel ID that differs from the tunnel's page needs correcting.
- An archived tunnel can't come back, so a new tunnel has to be created.
- A research preview tunnel for chart 2 or earlier, marked "This is a beta tunnel", has to follow the upgrade from research preview.
- A plan or compliance configuration that rules out tunnels is a matter for the Anthropic account team.

**Second error: `HTTP 401 Unauthorized`.** During the replacement, the engineer stored a setup token by mistake. After checking the token's status on the tunnel's page, they replace the connect token properly. The misplaced setup token remains valid. Because revoking it cuts off anything else that uses it, the engineer checks for other uses first and then revokes it.

**Third error: `refused inner TLS handshake` in the proxy's log.** The log line carries a `tunnel_domain` field. Compared with the staging tunnel's page in claude.ai, it shows production's domain, so the engineer corrects the wrong tunnel domain.

A research preview tunnel can be handled this way only on release 3.0.0 or later.